**Exercise: predict what the continue handler does**

This Python handler guards a continue request on a Claude message thread (Messages API beta `message-threads-2026-08-12`), sent without the SDK's thread helper. A replay means resending the full conversation with `thread={"type": "create"}`.

```python
def error_code(e: anthropic.APIStatusError) -> object:
    body = e.body if isinstance(e.body, dict) else {}
    return ((body.get("error") or {}).get("details") or {}).get("error_code")
```

```python
except anthropic.APIStatusError as e:
    code = error_code(e)
    if code == "thread_unsupported_request" or (code == "thread_not_found" and replayed):
        threaded = False
    elif code not in ("thread_not_found", "thread_already_continued", "thread_continue_in_flight"):
        raise
```

The `replayed` flag says whether the last reply came from a create request that replaced an existing thread. It is set with `replayed = previous_id is not None` after a create, and a successful continue resets it to `False`.

Work out each case before reading its answer.

1. *`thread_not_found`, `replayed` is `False`.* Neither branch acts. The turn proceeds to a replay.
2. *`thread_not_found`, `replayed` is `True`.* The first branch matches and threading ends for this conversation. Without this check, a conversation that the API can't store would be replayed on every turn.
3. *`thread_already_continued`, `replayed` is `True`.* The flag is paired only with `thread_not_found`, so the code replays into another new thread.
4. *`thread_continue_in_flight`, either flag value.* This also replays.
5. *`thread_unsupported_request`.* The turn is sent without `thread`.
6. *An error whose body is a string, or has no `details` key.* The helper substitutes `{}` at each missing level and returns `None`. `None` is not in the tuple, so the exception propagates.

In cases 1 to 5 the recovery request goes out during the same turn, so the absorbed error never reaches the caller.